**Programmatic or manual: which upgrade procedure applies to your MCP tunnel?**

A Docker Compose deployment of MCP tunnels for Claude Platform (research preview) has two recurring upgrade tasks: rotating the tunnel token and renewing the server certificate. Run both from inside the `mcp-tunnel/` deployment directory. The procedure depends on how you installed.

*If your compose file has a `setup` service,* you use programmatic access. To rotate the token, increment `--token-version` in that service's command, set the Workload Identity Federation identifiers, mint a fresh OIDC JWT, and run the first three commands below. The fourth renews the certificate.

```bash
docker compose run --rm setup
export TUNNEL_TOKEN=$(sudo cat data/tunnel-token)
docker compose up -d cloudflared

docker compose run --rm setup renew-cert --output=dir:/data
```

Because the setup component authenticates through Workload Identity Federation, it leaves no API token for you to revoke.

*If there is no `setup` service,* you installed manually. Rotate by clicking **Rotate token** on the tunnel detail page in the Claude Console, updating `TUNNEL_TOKEN` on every host, and running `docker compose up -d cloudflared`. The click kills the old token immediately, and a host whose cloudflared container restarts before you update it cannot reconnect, so move quickly. To renew, sign a replacement `data/tls.crt` with the CA you already have; the CA registered in the Console stays the same. A fresh shell needs `TUNNEL_DOMAIN` first.

```bash
export TUNNEL_DOMAIN=YOUR_TUNNEL_DOMAIN_HERE
openssl req -new -key data/tls.key -out /tmp/server.csr \
  -subj "/CN=${TUNNEL_DOMAIN}"
openssl x509 -req -in /tmp/server.csr \
  -CA data/ca.crt -CAkey data/ca.key -CAcreateserial \
  -out data/tls.crt -days 90 \
  -extfile data/tls.ext
```